`store.backend: postgres` puts a self-hosted Claude Managed Agents server on PostgreSQL and turns three settings into requirements. None of them has a default.

- `store.database_url`, the PostgreSQL connection string, is always required with this backend.
- `server.api_key`, the server API key, is required unless `auth.refuse_server_api_key` is `true`.
- `store.credentials_encryption_key`, which encrypts stored credentials, is required unless `store.allow_unencrypted_credentials` is `true`. Some deployments, Docker Compose among them, need it even with that exception enabled.

The encryption key can only come from the environment, as `CMA_STORE__CREDENTIALS_ENCRYPTION_KEY`.